Microsoft Defender for Endpoint certificate indicators for Claude Desktop on third-party (3P) on Windows are built from certificates that the administrator exports. Export them from the signatures on the Claude Desktop installer and on the agent helper that the devices run; the helper is the signed binary behind chats, tasks, and Code sessions. Before adding a certificate, check its SHA-1 thumbprint against Anthropic's listed ones: `60C2D9C51F09822FFF4F194DE9EEDB67451292D1` (issued October 2026) and `0D7581D2C51C59DF686C3000C70BF543F9F6C6CB` (issued October 2025).